A trademark paralegal has just installed a new tool and dreads spending a day typing in the firm's marks, letter templates and sign-off rules. She wants to know how long setup takes and what to gather.

On first use, the IP Counsel Plugin in Anthropic's claude-for-legal repository runs a cold-start interview, a conversation of ten to fifteen minutes about how the practice works. This command starts it or re-runs it:

```
/ip-legal:cold-start-interview
```

The questions cover practice area mix, jurisdiction footprint, enforcement posture, approval matrix and escalation triggers. Next the plugin asks for whatever documents the user has: portfolio list, brand guidelines, cease-and-desist (C&D) templates, enforcement playbook and open source (OSS) policy. It extracts the details from those documents so she does not have to re-type them. Collecting the files beforehand is her preparation.